Kenji, a contractor building a bot that answers slash commands in a client's Zoom chat, copied a config file from an earlier project that only sent messages as a user. He suspects it is incomplete.

It is. A bot-level app uses the Chatbot API, and the Zoom plugin's team-chat setup guide in anthropics/knowledge-work-plugins lists this `.env` file for it:

```bash
# .env file
ZOOM_CLIENT_ID=your_client_id_here
ZOOM_CLIENT_SECRET=your_client_secret_here
ZOOM_BOT_JID=v1abc123xyz@xmpp.zoom.us
ZOOM_VERIFICATION_TOKEN=your_webhook_secret_token
ZOOM_ACCOUNT_ID=your_account_id

PORT=4000
```

Three values are new to him. `ZOOM_BOT_JID` takes the Bot JID from **Features → Chatbot → Bot Credentials**. `ZOOM_VERIFICATION_TOKEN` holds the webhook secret token from **Features → Team Chat Subscriptions**, which is used to verify webhook signatures. `ZOOM_ACCOUNT_ID` comes from **App Credentials → Development**, the same place as the client ID and secret.